Someone new to the Claude API is adding a quote-drafting feature to a landscaping company's booking site. So far she has been editing a throwaway script, rerunning it and printing raw output to see what each parameter changes.

Playground in the Claude Console replaces that loop. On August 18, 2026, the tool called Workbench became playground, at platform.claude.com/playground. It supports every Messages API parameter, so any setting she would put in her script can be tried there first. Its templates demonstrate API features such as code execution and web search.

For each run, playground shows the full SDK request and the API response. She can adjust the quote prompt, run it, and read exactly what was sent and what came back before writing the site's integration.